**Which launcher configuration Claude Code uses**

A corporate launcher for the processes Claude Code starts from its own binary can be declared in two equivalent ways, and the environment variable wins over the setting when they are both set. The setting is `processWrapper`, available in Claude Code v2.1.210 or later. The variable that outranks it is `CLAUDE_CODE_PROCESS_WRAPPER`, which needs v2.1.208 or later and has no effect on Windows. For the launcher used by the VS Code extension, look to a third name, `claudeProcessWrapper`, which the extension configures separately.